`dynamicwhere` is the name of the one skill included in DynamicWhere.ex, a plugin in the Claude marketplace. The skill is described as an API reference, and it covers two things: the DynamicWhere.ex .NET library itself and that library's Policies packages. No other component appears under "What's included" on the plugin's listing.